**If an Inference hooks file frame reports no Purview label, does that prove the document was never labeled?**

It doesn't. The `sensitivity_labels` object in a file frame tells your AI security server what the file says about itself. A Microsoft Purview sensitivity label is only text stored in the file, so any person able to edit the file can alter a label or strip it out.

That applies in both directions. An empty `labels` list under `found` means Anthropic found no label, and someone may have removed one. A label that is listed may have been changed from an earlier one. Write label rules knowing that an editor of the file controls this value.

File frames come from file checks, a beta feature, and Inference hooks are open only to Claude Enterprise organizations.